**Copy-paste script for seeing Claude spans locally**

*Need a full working snippet. Anthropic PHP SDK, OpenTelemetry, output to console.*

This setup prints each span to the console:

```php
use Anthropic\Client;
use OpenTelemetry\API\Trace\Propagation\TraceContextPropagator;
use OpenTelemetry\SDK\Sdk;
use OpenTelemetry\SDK\Trace\SpanExporter\ConsoleSpanExporterFactory;
use OpenTelemetry\SDK\Trace\SpanProcessor\SimpleSpanProcessor;
use OpenTelemetry\SDK\Trace\TracerProvider;

$tracerProvider = new TracerProvider(
    new SimpleSpanProcessor((new ConsoleSpanExporterFactory())->create()),
);
Sdk::builder()
    ->setTracerProvider($tracerProvider)
    ->setPropagator(TraceContextPropagator::getInstance())
    ->buildAndRegisterGlobal();

$client = new Client();
```

Reading from the inside out, the factory creates a console exporter, `SimpleSpanProcessor` wraps that exporter, and `TracerProvider` receives the processor. The builder chain then registers the provider globally. Keep the `setPropagator` call, because OpenTelemetry for PHP registers no propagator when it is built in code. Run all of this ahead of the first Claude API call that should be traced.